Halfway through a long Slack thread about late invoices, an accounts assistant named Grace hears that an admin has just given Claude access to the billing API. In her thread, though, Claude isn't using it.

The admin added a Claude Tag authorization server connection, which lets Claude call company APIs with tokens from the company's own OAuth 2.0 server. New threads pick up such a connection on their own, but Grace's thread was already running. Her first step is to ask Claude to use the API and name its host, for example `api.example.com`. If Claude still can't reach it, she sends this in the same thread:

```text
@Claude !restart
```

Claude then continues from a fresh session that has the organization's current configuration, including the new connection, provided its bundle applies to her channel.